Fable and Mythos models account for seven of the IDs that support structured outputs on Claude Platform. With structured outputs, Claude's response follows a JSON schema that the request supplies.

- Fable: `claude-fable-5-2`, `claude-fable-5-1` and `claude-fable-5`
- Mythos: `claude-mythos-5-2`, `claude-mythos-5-1`, `claude-mythos-5` and `claude-mythos-preview`

That makes three Fable models and four Mythos models for this stable feature.